Timetable changes at a regional bus company go live the moment Claude overwrites the schedule file, and the passenger notices it drafts are never rechecked. The developer has been catching mistakes by eye.

His instructions are an Agent Skill, and Anthropic's checklist pairs two safeguards with two kinds of work. Critical operations need validation or verification steps. Quality-critical tasks need feedback loops.

Overwriting the schedule is the critical operation. The plan-validate-execute pattern fits: Claude writes a structured plan, and a script validates it before anything is applied.

```markdown
1. Write planned edits to changes.json
2. Run scripts/validate_changes.py
3. If errors appear, fix changes.json and validate again
4. Apply the edits, then verify the schedule
```

Claude can iterate on the plan without touching the original file. The notices are the quality-critical task, so their workflow should include a feedback loop in which a draft is checked, corrected and checked again.